**Every point is off after switching Claude models**

When all converted coordinates drift with no error, check which image limits the code assumes. A 1920x1080 image is processed as 1456x819 on standard-tier models but is not resized on Claude 4.7 and later, which use the high-resolution tier. Applying standard-tier scaling there moves (960, 360) to roughly (1266, 475). Correct rescaling in the Claude API takes the resized size from the called model's tier, clamps each value to it, then multiplies by the original-to-resized ratio, as in this Python:

```python
def to_original(x, y, original_width, original_height, resized_width, resized_height):
    x = min(max(x, 0), resized_width)
    y = min(max(y, 0), resized_height)
    return (x * original_width / resized_width,
            y * original_height / resized_height)
```